**Q: I'm starting a C++ Zoom Meeting SDK app on Windows. Does the Zoom plugin for Claude give me any ready-made callback classes, or do I write them from scratch?**

It gives you starting points. The partner-built Zoom plugin, in Anthropic's knowledge-work-plugins GitHub repository, includes a Windows Meeting SDK reference with three C++ event listener templates. An event listener is a class whose methods handle events from the SDK. `AuthServiceEventListener.cpp` covers authentication results, login, logout and identity expiry. `MeetingServiceEventListener.cpp` covers meeting status changes and related notifications. `MeetingRecordingCtrlEventListener.cpp` covers recording status and recording privileges. Most methods in these templates print a message to the console, and the authentication and meeting templates also call function pointers that your app passes in.